A structured Markdown report was the form that an extraction from a quarterly earnings PDF took when Claude Haiku 5.5 worked as a sub-agent on Apple's fiscal 2023 statements. Its numbered headings began with Document Identification and moved through Total Net Sales for the Quarter, Net Sales by Category and Net Sales by Reportable Segment to Key Contributors to Changes in Net Sales. This layout appears in the sample output of the Claude Cookbook's "Using Haiku as a sub-agent" recipe, dated March 13, 2024.